Plants on Infor M3 always supply routings to Claude for Manufacturing as an export. Plants on NetSuite can supply them by connector, but only where manufacturing routings are licensed; without that license, an ERP export or an Excel sheet stands in. A routing here holds operations, work centers, and setup and run standards per part and revision. These rules belong to `data-consolidate`, the skill in Anthropic's plugin that joins plant data.